**`save_to_disk` and file uploads in Claude in Chrome**

`save_to_disk` is an option on screenshot actions in Claude in Chrome. Before Claude Code 2.1.211 it did nothing. From that release on, it writes the screenshot image to disk and returns the path of the file. Claude Code 2.1.211 also carried a second change for Claude in Chrome, which hardened the validation of paths used for file uploads.